The notify-templates skill of the StockPilot inventory-agent workshop reduces sending a notification to two steps. The first is one read for the needed data, which applies only if Claude does not already have it. The second is one append to the outbox file, `/mnt/user/sinks/outbox.jsonl`. The skill closes with a test: "If you're making more than two calls to send a notification, you've over-engineered it."